The search results feature of Claude, which uses `search_result` blocks to make a developer's content citable, is stable on seven platforms: the Claude API, Amazon Bedrock, Amazon Bedrock (bedrock-runtime), Claude Platform on AWS, Claude Models on Google Cloud (Anthropic managed), Claude Models on Google Cloud (Google managed) and Microsoft Foundry. None of these lists it as beta. The feature is also eligible for zero data retention (ZDR), with the caveat that restrictions apply to Covered Models.